Claude Code changed in three ways alongside the Claude Opus 4.8 launch on May 28, 2026. Auto mode, for long-running tasks, was expanded to more users. Max plan users began defaulting to fast mode, which generates output tokens significantly faster, on Claude Opus 4.8. Workflows appeared as a research preview that let users define and run multistep agentic plans.